**How do I stop notifications from interrupting my Claude Code mod's dialog?**

*My pane asks the user a yes/no question, and toasts keep popping up while they read it. Can I mute just mine?*

Open the pane with `holdToasts: true`. It's meant for a dialog the user answers and then leaves:

```javascript
await $.ui.open({ id: 'confirm', holdToasts: true })
```

In the terminal, the hold lasts as long as that pane is the one showing, and any toast raised meanwhile waits until the hold ends.

It won't mute only yours, though. Along with your `$.ui.toast` calls, Claude Code holds toasts from other mods and its own short-lived notifications. For that reason, omit the field on a pane that stays open, so the user keeps seeing those messages.